**Admin tool has the org key only. Enough to find and stop a session?**

*I'm building a small internal console for self-hosted Claude Managed Agents that lists work and stops whatever I pick.*

The organization API key covers the stop call but not the lookup. To stop a session you need the target work item's ID, and `ANTHROPIC_WORK_ID` isn't populated automatically in operations tooling, since that tooling runs away from the worker host.

Work item IDs come from the List Work Items endpoint, which rejects the organization API key. Authenticate that request with the environment key:

```
Authorization: Bearer $ANTHROPIC_ENVIRONMENT_KEY
```

Set `ANTHROPIC_WORK_ID` to the ID you found, then call the stop endpoint with your organization API key. Self-hosted Managed Agents is a beta feature.